**Retriever class pattern in Python**

The `Retriever` class from the Claude Academy course on Claude with Google Cloud's Vertex AI wraps several search indexes for a multi-index RAG (retrieval-augmented generation) pipeline. Its constructor stores the indexes in a list, `add_document` passes a document to each one, and `search` gathers every index's results before applying reciprocal rank fusion, a merge based on rank positions. The merge logic is omitted here.

```python
class Retriever:
    def __init__(self, *indexes):
        self._indexes = list(indexes)
    
    def add_document(self, document):
        for index in self._indexes:
            index.add_document(document)
    
    def search(self, query_text, k=1, k_rrf=60):
        # Get results from all indexes
        all_results = [index.search(query_text, k) for index in self._indexes]
        
        # Apply reciprocal rank fusion
        # ... merge logic here ...
```